A draft pull request, a pull request from a fork, and one whose author has no write access to the repository are all passed over by PR Steward, the Claude agent that pushes fixes to GitHub pull requests. A team that wants drafts covered, or that wants the agent normally to wait until someone asks for it, can have the repository's setting changed by an Owner or Claude Ship admin. The feature is in public beta for Team and Enterprise plans.